A developer is porting a Claude Tag gateway to another language. She decodes a token, compares its audience field with her registered address as plain text, and finds that they don't match even though the address looks right.

The cause is the claim's shape. In a Claude Tag identity token, the audience claim `aud` is a JSON array with one element on the wire, which is standard JWT. For a gateway registered as `https://gateway.example.com`, the claim is an array holding that address, so a comparison against a bare string is looking at the wrong form.

The code in anthropics/claude-tag-wif-gateway-sample uses the library's audience check and does not compare raw claim text, as the Claude Tag documentation recommends. Her port should do likewise and give the registered audience value to its JWT library's audience check.